**`default_config` and `configs` on an `mcp_toolset`**

An `mcp_toolset` entry in Claude Managed Agents (beta) supports a `default_config` object and a `configs` array. Both apply to the tools that the Model Context Protocol (MCP) server exposes. Each `configs` entry accepts only three fields: `name`, `enabled`, and `permission_policy`. The `name` is the bare tool name as the server reports it, such as `get_issue`.

```json
{
  "type": "mcp_toolset",
  "mcp_server_name": "github",
  "default_config": { "enabled": false },
  "configs": [{ "name": "get_issue", "enabled": true }]
}
```